Every pay period, a fleet supervisor at a distribution charity sees the same handful of drivers working late. Montgomery County Food Bank in Texas had that pattern: drivers and operations personnel serving 96 partner agencies built up overtime because the food bank accepted every requested delivery time. Claude helped analyze routing, shift patterns and delivery requirements. That analysis led the food bank to stagger start times, so overtime no longer fell on the same few drivers. The food bank reported that biweekly driver and warehouse associate overtime fell from 99 hours to 11. President and CEO Scott Burns credited the drop in large part to the shift analysis that Claude supported, so the figure is the food bank's own result and is not attributed to Claude alone.